**My MCP server gained a new tool while my chatbot was running, and Claude never saw it. I built the client from the Python tutorial and figured the tool list stayed in sync. What's going on?**

That client doesn't keep it in sync. The Python client from the Model Context Protocol (MCP) tutorial, docs version 2026-07-28, lists tools only once, when it connects, and does not follow later changes to the server's tools. This is the code in its `connect_to_server` method:

```python
response = await self.client.list_tools()
self.tools = [
    {"name": tool.name, "description": tool.description, "input_schema": tool.input_schema}
    for tool in response.tools
]
```

Each `tool` in `response.tools` becomes a dict with `name`, `description` and `input_schema` keys. A tool added after that call is missing from `self.tools`.